Each new franchise of a car-wash chain gets its own Claude API workspace for a customer chat assistant. The developer's onboarding script stops at a manual step where someone clicks through the Claude Console to set per-minute ceilings, and a typo in the script's config once listed a far larger number than the company is allowed.

The Rate Limits API removes the manual step. It reads the current rate limits of the organization and of its workspaces, and it sets workspace rate limits programmatically.

An oversized value needs care. When a workspace limit is set above the organization's, the Rate Limits API stores it but enforces the lower of the two. The stored number can therefore be higher than what the franchise really gets. The script can read the organization's limits first and compare them with the configured value before setting it.